**Attaching to a session on Amazon Bedrock**

Connecting to a session through the Claude Platform CLI, `ant`, calls for a different command when the CLI is using Amazon Bedrock. Do not reach for `ant beta:sessions connect` in that case. Bedrock has its own version under the `beta:bedrock:` prefix, so after naming your region you run `ant beta:bedrock:sessions connect`:

```sh
export ANTHROPIC_BEDROCK_REGION=us-east-1
ant beta:bedrock:sessions connect
```